**Q: I'm new to this. When I tag @Claude in a channel and we go back and forth in the thread, is that just between Claude and me? I assumed that since I started it, it's sort of my conversation.**

No, it belongs to the channel. With Claude Tag, everyone in a Slack channel can read the threads where Claude works, and admins in the channel can read them like any other member. Your request, your follow-ups, and Claude's replies are all visible to them.

For example, if you ask Claude in `#launch-week` to pull together what's still open, colleagues in that channel can read the thread, and one of them can reply to steer the work. Admins have no dedicated page listing the individual messages people send Claude, but that doesn't hide a channel thread from the channel's members.